Every call to a main agent pays for each sentence in its prompt and each tool definition in its tool list, and an edit to either can shift the routing of tasks that have nothing to do with the change. No such edit stays local to one task. The response is to make it no larger than the change requires and to write the exact edit down in `change.md`. That guidance holds in every step of the `single-agent-loop` skill, from Anthropic's single-agent-loop-kit repository.